Six tools make up the tool list of one financial data server in the Claude marketplace. Two are named `search` and `fetch`, three more are named `create_rule`, `get_rule` and `delete_rule`, and the remaining one is `current_date`. This set belongs to the Model Context Protocol (MCP) server from viaNexus, listed for Claude as viaNexus vAST.